`sandbox_runner.py` is the script that runs inside each Modal Sandbox in the Modal self-hosted sandbox demo of Anthropic's claude-quickstarts repository. It decodes the sessions token, a credential scoped to one managed-agent session, from the `ANTHROPIC_WORK_SECRET` environment variable. It then builds the Anthropic client with that token and calls `handle_item()`, the per-item form of the SDK worker, which services one work item that something else has already claimed:

```python
client.beta.environments.work.worker(...).handle_item()
```